Owen, a real estate agent, has had Claude on his Windows PC for a long time. He wants updates sooner and finds the right option under Settings > Desktop app, but it is grayed out and he can't click it.

The option is Release channel in Claude Desktop, which sets whether the app updates to Stable versions (the default, released less often after more testing) or Latest versions (about once a day, and possibly less reliable). It is grayed out when Claude for Windows was installed with an older installer.

To change his channel, Owen has to reinstall Claude Desktop from the Claude downloads page. Reinstalling can put data stored on the computer at risk, so he should save anything he needs first. After that, he can reinstall, return to Settings > Desktop app, and select "Latest" under Release channel.